Seven terms serve as triggers for a single skill in the Zoom plugin for Claude: "virtual agent web", "zoomCampaignSdk", "zcc-sdk", "campaign embed", "entry id", "waitForReady" and "engagement_started". They are declared under the `triggers` key, directly below this setting:

```yaml
user-invocable: false
```

The skill that declares both the setting and the seven terms is `virtual-agent/web`, which covers the Zoom Virtual Agent SDK for web embeds. It ships in the partner-built Zoom plugin within Anthropic's knowledge-work-plugins repository on GitHub.